Overnight, a robotics lab's transcript browser went blank. It reads local sessions, the ones that run on users' machines, through Claude's Compliance API. Each session lookup now returns 404, and so does the call that lists sessions:

```text
Local sessions are not available.
```

The developer's first guess is that the sessions were wiped, and she prepares to clear the backlog of pending IDs. That would be a mistake. Every local session call, the list included, returns this message while those endpoints are unavailable to the parent organization. It does not depend on which session ID was requested, so it reveals nothing about whether a given session exists, and the condition can be temporary.

She changes the 404 handler so that this message leaves queued session IDs in place for a later attempt.